`target_id` identifies the grantee on the `role_assignment_granted` and `role_assignment_revoked` activities in the Claude Compliance API feed (`GET /v1/compliance/activities`). What it contains depends on the grantee. It is a user ID for a member or for an account outside the organization, a group ID for a group, and the organization ID for an organization-wide grant. For an invitee identified only by email address, it is an opaque "email:" key. The field is an optional, nullable string.